Kai, a cybersecurity startup that runs exposure management autonomously, treated model selection as critical. Its case study on claude.com explains that at Kai's scale a single model error does not stay contained: it propagates through the pipeline, leaving a real vulnerability unremediated or an asset misattributed. CTO Damiano Bolzoni added a commercial bar: "The CISOs we spoke with were not going to act autonomously on findings from a system that could not function at the level of their best analysts."